**`ANTHROPIC_BEDROCK_BASE_URL`, `ANTHROPIC_VERTEX_BASE_URL`, `ANTHROPIC_FOUNDRY_BASE_URL`**

These provider-specific base URL variables, along with `ANTHROPIC_AWS_BASE_URL`, route Claude Code to a cloud provider through an LLM gateway, which is a proxy that an organization runs between Claude Code and the model provider. Each one is set in place of `ANTHROPIC_BASE_URL`. Use one only when your gateway team specifically named Amazon Bedrock, Google Cloud's Agent Platform, Microsoft Foundry, or the Claude Platform on AWS. If your verification request to the gateway already returned JSON, you can skip these variables.

```bash
export ANTHROPIC_BEDROCK_BASE_URL=https://llm-gateway.example.com/bedrock
```